**Two plugin questions. Can a script tell whether a freshly installed Claude Code plugin still needs configuring, and can a mod's pane tell when the prompt is hidden?**

Claude Code 2.1.323 added a field for each. The result of `claude plugin install --json` now includes `unsetOptionCount`, which gives how many of the plugin's `userConfig` options are not yet set. A script can read that number after an install to see whether any options remain to be filled in.

For mods, the props that a mod's pane is drawn with now include `isPromptCovered`. It tells the pane when a dialog, or a field above the prompt, covers the prompt.